Sofia inherited an invoice-preview MCP App for a small accounting firm. She wants Claude to add line items to the invoice on screen, so she writes the registration code in the script of the app's interface. The script fails with this error:

```
app.registerTool is not a function
```

She is creating an app tool, which lets Claude change what a view shows. A view is one rendered instance of the app's UI in Claude. The function name is correct, but her dependency is too old: this error means that the installed `@modelcontextprotocol/ext-apps` package is older than 1.7.0, and `app.registerTool` requires 1.7.0 or later.

Sofia has two fixes. She can upgrade the package. Or she can register the tool by setting the `onlisttools` and `oncalltool` handlers, with her own JSON Schema for the input.